A medical writer has been asked to describe what could go wrong with a new infusion, and he does not want to rely on the team's recollection. He needs to know which documents to pull and cite.

The NIH/FDA protocol template in the clinical-trial-protocol skill, part of Anthropic's anthropics/healthcare GitHub repository, answers this in its guidance for Section 8.3, Adverse Events and Serious Adverse Events. Authors are told to consider the risks of the study intervention, meaning the drug, biologic or device under study. They should both review and reference the applicable sources of information. The template names the IB (Investigator's Brochure), the package insert, device labeling, literature and other sources that describe the study intervention. The writer gathers whichever of these apply to the infusion, reads them for risks, and cites them in the protocol text.